EFS ZDR, short for zero data retention (ZDR) with Enterprise Frontier Safeguards (EFS), can be offered by eligible companies building on Claude. In its December 17, 2026 announcement of the beta, Anthropic said that companies eligible to offer it would be notified with instructions on how to get started. For learning how to set it up, Anthropic directed them to the developer docs.